`user-removed` fires in the Zoom Video SDK for Web when a participant leaves, and the Zoom plugin's event-handling guide (in Anthropic's knowledge-work-plugins repository) names it as the place to clean up. The cleanup it asks for is detaching the departing participant's video. Its example calls `detachVideo` on the `stream` object with each departing user's `userId` and catches any rejection.

```javascript
client.on('user-removed', (payload) => {
  payload.forEach(user => {
    stream.detachVideo(user.userId).catch(() => {});
  });
});
```